**PATH and missing tools in Claude Desktop Code tab sessions**

PATH, as set up by your shell profile, is one of three things to check when Claude in a Claude Desktop **Code** tab session can't find `npm`, `node`, or another CLI command. Confirm that the tools run in your regular terminal. Check that the shell profile sets PATH up properly. Then restart the desktop app, which reloads environment variables.